`phone:read:admin`, the classic Zoom OAuth scope described as "View all users' phone information", lists every API that `phone:read` lists. In the Classic OAuth Scopes reference of the partner-built Zoom plugin in Anthropic's knowledge-work-plugins repository, all 30 APIs under `phone:read` also appear under `phone:read:admin`. The admin scope then adds many account-level read APIs, such as Get account's call logs, List phone numbers and List devices.